Forced `tool_choice` values, meaning `{"type": "any"}` (use at least one tool) and `{"type": "tool", "name": "..."}` (use the named tool), are accepted or refused by the Claude API according to the model. Claude Fable 5 and Claude Opus 5 take both. Neither value is accepted by Claude Fable 5.1, Claude Fable 5.2, Claude Mythos 5.1, Claude Mythos 5.2, Claude Opus 5.5, Claude Opus 5.6, Claude Sonnet 5.5 or Claude Sonnet 5.6, which return a 400.

```json
"tool_choice": {"type": "tool", "name": "get_weather"}
```